The list-forms and display-form skills in Form Creator, a Jotform plugin for Claude, have separate jobs. The first, list-forms, finds or lists the user's forms by name, topic or date. The second, display-form, shows one specific existing form so that the user can see or try it. The display-form skill is not meant for finding or listing forms, nor for sharing a form's link.